**Q: What's the unreadable `signature` string in the `thinking` block I got back from Claude Opus 4? Looks like garbage.**

It is the model's full thinking in encrypted form. When Anthropic launched Claude Opus 4 and Claude Sonnet 4 on May 22, 2025, both with extended thinking capabilities, it set a default behavior for Claude 4 models: extended thinking returned a summary of Claude's full thinking process. The complete thinking was encrypted and delivered in the `signature` field of the `thinking` block output.

So a `thinking` block from Claude Opus 4 or Claude Sonnet 4 carried two things by default. The part you could read was the summary, and the `signature` field held the full reasoning, encrypted, which is why it isn't legible.